**Which research fields does Claude Science cover, and who is it for?**

Claude Science, Anthropic's application for the digital steps of research, ships with domain capabilities across genomics, single cell, proteomics, structural biology, cheminformatics and more. The list is open-ended: Anthropic's Claude Science product guide names those five fields and indicates that there are others. As for the audience, the guide identifies four groups of primary users: computational biologists, bioinformaticians, research scientists and PIs (principal investigators). It describes Claude Science as the Claude surface built for scientists.